**LTI activity types in the Claude Compliance API**

`lti_launch_initiated`, `lti_launch_success`, `lti_platform_created` and `lti_platform_updated` are the LTI values of the `activity_types[]` filter on `GET /v1/compliance/activities`. `lti_launch_initiated` records the start of an LTI launch, and `lti_launch_success` records one that completed successfully. The two platform types describe work by Anthropic staff: creating or updating an LTI platform integration on behalf of an organization.